Kenji, a student learning TypeScript, built a chat button in Anthropic's email-agent demo (in the claude-agent-sdk-demos repository). When it broke, he had no explanation of the failure and no record of what had run.

The demo's action-creator skill, which guides Claude in writing these one-click actions, has best practices for this. It tells Claude to always wrap operations in try-catch and return meaningful errors, and to return human-readable success or failure messages. It says to use `context.log()` for debugging and an audit trail; those entries are visible in server logs. It also says to use `context.callAgent()` for intelligent processing. Here `context` is the `ActionContext` passed to the handler.

```typescript
context.log(`Starting action: ${config.name}`);
try {
  // operations, including context.callAgent() where needed
  return { success: true, message: "Action completed successfully" };
} catch (error: any) {
  context.log(`Action failed: ${error}`, "error");
  return { success: false, message: `Failed: ${error.message}` };
}
```

With this shape, Kenji gets a readable failure message and a log entry.